Version 2.0.0 of the Anthropic Python SDK is the first release of the `anthropic` package to use Claude API version `2026-10-21`. An API version is used by every request to the Claude API, and this SDK's requests use the API version that was current when the SDK's major version was released. Releases earlier than 2.0.0 do not use `2026-10-21`.